**Q: I found a list of latency tweaks for Claude, but we build on the Agent SDK. Do they all apply to us?**

Not necessarily, for two reasons. First, the latency levers available to you (settings and design changes that shorten a wait) differ by platform, so check which platform your application calls Claude through before planning a change. Second, when a project runs on a framework such as the Agent SDK or Managed Agents, the framework sets many of those levers, and your application code doesn't.

Go through the list and sort it into the levers your code controls and the ones the Agent SDK decides. Put your effort into the first group, and confirm each change with a timing measurement and a quality eval.